**Reading a three-part label such as "(plugin:plugin-name:review)"**

When a Claude Code `/help` entry reads `/security (plugin:plugin-name:review)`, the final part, `review`, is the name of a folder inside the plugin's `commands/` directory, and the command is defined by `commands/review/security.md`. Likewise, `/prod (plugin:plugin-name:deploy)` comes from `commands/deploy/prod.md`. Any subdirectory under `commands/` lends its name in this way, following the pattern "(plugin:plugin-name:namespace)". The plugin-dev plugin's command-development reference calls that folder-derived part the namespace.